**No room for another cloud account**

A media company runs a separate AWS account for each of its news brands. Connecting them to Anthropic went smoothly until the latest one was turned away.

Claude Platform's Verification Portal says “Account limit reached” when an organization already has the most accounts that it can link on the selected cloud. To link more, the admin contacts the Anthropic account team or Anthropic support.

The same message can appear in a second situation. When refreshing a linked account says “Couldn’t verify access”, the fix is to click **Link account** and enter that same account to grant access again. If “Account limit reached” shows up on clicking **Next** during those steps, contact Anthropic support and say that the account is already linked.